**Q: My deploy script reads the agent from Claude Managed Agents, deep-compares it with my local config, and always finds a difference. Is my config drifting?**

Not necessarily. A read of an agent can hold fields and defaults that you never sent, so a full comparison can report differences even when your settings are intact. To decide whether the agent needs an update, compare only the fields that you set yourself.

When a real difference does call for an update, remember that updates replace `tools`. A custom tool (one your application executes) sent without its `permission_policy` is silently reset to the default, `always_allow`. Have your script send each custom tool's policy again whenever it sends `tools`.